**`ccpool_` and `env_` IDs from the Claude Code CLI**

Environment IDs that begin with `ccpool_` belong to self-hosted environments, while `env_` IDs belong to Anthropic-hosted ones, and the Claude Code CLI targets them differently. An Anthropic-hosted environment is chosen with the `/remote-env` command. Sending one dispatched session to a self-hosted environment, regardless of the `/remote-env` pick or the fallback, is done on v2.1.224 or later by passing its `ccpool_` ID to `--environment <environment-id>`. The override lasts for that invocation, and the flag refuses `env_` IDs.